**Pre-mortem: how our identity provider route could go wrong**

Our team runs a Claude Enterprise MCP tunnel from the Helm chart and plans to add a route so that Claude can call our OAuth authorization server. Before shipping, we imagined the change had failed and listed the likely causes.

**The proxy can't connect to the identity provider.** Its address lies outside the RFC 1918 private ranges, which are what the proxy allows by default. We need the narrowest range that covers it in `upstream.allowed_ips`, under `gateway.config`.

**Sign-in works, but the wiki and ticketing servers go dark.** Two edits can cause this. Once `upstream.allowed_ips` is set, the default ranges are gone, so the ranges of those servers belong in the list too. Our egress policy is also on, which means the top-level `networkPolicy.egress.mcpServers` value must name the authorization server. The list is empty today, and its first entry removes the default rule that allows all pods in the release's namespace. The wiki and ticketing servers must go in alongside it.

**We expose more than intended.** A route named `auth` to `https://sso.example.corp:8443` appears to Claude as something like `https://auth.abc123.tunnel.anthropic.com`. Every path on that host and port becomes reachable by Claude and by any process that can reach the proxy. We will ask the identity team for an address limited to the OAuth endpoints.

**Other applications are caught by surprise.** We lean toward split metadata, in which the metadata documents give browsers one hostname and Claude a tunnel hostname. It fits only if no case for the alternative, the connector setting called Tunnel OAuth configuration, applies. Split metadata changes the `issuer` for each application that validates it, and members who are connected might need to connect again.